**Q: What goes after `--dangerously-load-development-channels`? Plugin name? Server name?**

Either one, with a prefix that says which kind of entry it is. This Claude Code flag, used during the channels research preview to load a channel that isn't on the approved allowlist, takes two entry types:

```bash
# A plugin you're developing
claude --dangerously-load-development-channels plugin:yourplugin@yourmarketplace

# A bare .mcp.json server with no plugin wrapper yet
claude --dangerously-load-development-channels server:webhook
```

Use `plugin:` followed by the plugin and marketplace names once your channel is packaged as a plugin. Use `server:` followed by the server's name when it is only an entry in `.mcp.json`; here `webhook` is the key under `mcpServers`. A channel is an MCP server that pushes events into your session, so load only ones you trust.